"Where are my answers?" asks a developer at an auto parts catalog, who has just submitted 5,000 description requests to Claude through the Message Batches API. The code expected finished text in the reply to that call, as with a normal Messages API request.

Batches work in three steps. First, the call creates a Message Batch, which holds the Messages requests that were provided. Second, the system processes the batch asynchronously and handles each request independently of the others. Third, the developer polls, meaning checks the status of the batch repeatedly, and retrieves the results when processing has ended for all requests.

The fix is to split the job in two: one part submits the batch, and another checks its status from time to time and downloads the results afterward. Most batches finish in less than 1 hour.